**Glossary: four terms that govern a Console organization funded by a Claude plan**

A Claude Console organization that is linked to a Claude Max, Ultra, or Team plan receives monthly Claude API credits. Four terms describe how those credits interact with the organization's limits.

**Included credits.** This is the monthly balance that the plan supplies. It refreshes on the plan's billing cycle, or monthly when the plan is annual. Having it doesn't alter how rate limits and spend limits operate.

**Monthly spend cap.** This is the limit on what the organization can spend in a month. Requests paid from included credits count against it. The cap resets on the first day of each calendar month, so it follows a different schedule from the credits. For a subscriber whose plan bills on the 18th, the cap starts over on the 1st and the credits refresh around the 18th, shortly after the plan payment is processed.

**Tier minimum.** Linking to an eligible plan sets a floor under the organization's usage tier. Every linked organization reaches at least the Start tier. When monthly credits are over $200 USD, the floor is the Build tier. A Max plan ($100 USD) and an Ultra plan (exactly $200 USD) therefore get the Start floor, while a Team pool of $260 USD gets the Build floor.

**Tier progress.** Included credits don't count toward moving to a higher usage tier. Aside from the Start or Build minimum, claiming them leaves the organization's tier where it was. An organization that already sits above the floor sees no tier change when it links a plan.